Anthropic's mental model for Claude Skills, given in "Improving frontend design through Skills" (November 12, 2025), is that "skills are prompts and contextual resources that activate on demand, providing specialized guidance for specific task types without incurring permanent context overhead." Permanent overhead here refers to instructions that occupy the context window on every request. Anthropic adds that skills solve this problem by making effective prompts reusable and contextual.